Volunteers at a genealogy society use an assistant that searches parish records several times before answering. Between searches the screen stays empty, then a whole paragraph appears at once.

The assistant runs on the Claude SDK tool runner, a beta helper that executes tools when Claude calls them and manages the request/response cycle. Its streaming mode processes each turn's response incrementally. Every iteration of the runner then yields a stream object, and that object is iterated for events. The code becomes two nested loops: the outer one advances once per turn (one API call), and the inner one reads that turn's events. In Python:

```python
client = anthropic.Anthropic()
# search_records is a tool defined with @beta_tool
runner = client.beta.messages.tool_runner(
    model="claude-opus-5-6",
    max_tokens=1024,
    tools=[search_records],
    messages=[{"role": "user", "content": "Find baptisms for the Hale family."}],
    stream=True,
)

for message_stream in runner:      # one per API call
    for event in message_stream:   # events within that turn
        print("event:", event)
```